A data engineer named Tomás wants Claude Code sessions in his company's self-hosted environment to call an internal package host that requires a sign-in. His first idea is to paste the password into the startup script of each runner, the machines that run those sessions.

The self-hosted Agent Proxy, in public beta, fits this job, because sessions reach allowed hosts through it and it has its own credential handling. That handling covers four things: secret references, a secrets file, cloud secret managers, and the proxy's own AWS and Google Cloud identities.

In a finished setup, Claude Tag bundles apply to the runners' sessions and allow the hosts they need, with a credential where a host needs a sign-in. Tomás allows the package host that way. If he uses the Claude Code CLI to help with setup, he enters the Agent Proxy key and any passwords himself, in his own terminal.